**Discernment**

Discernment is the term that Anthropic's AI Fluency course uses for evaluating a result from Claude. In practice it means reading and judging what Claude produced, such as a sales deck, before you use or share it. Two requests support that review. Asking Claude to cite its sources lets you trace each point back to where it came from. Asking Claude to state its assumptions shows you where context may be missing. Both can be written into the original message.